**Who's behind the MCP Memory plugin, and has Anthropic checked them out at all?**

MCP Memory is made by Mnemoverse, whose contact address on the listing is hello@mnemoverse.com. The plugin appears in the Claude marketplace on claude.com, where its developer tier is shown as Verified. The marketplace explains that label this way: "Verified plugins come from developers whose identity Anthropic has verified." So the check that the label describes concerns who the developer is, and Mnemoverse is a developer whose identity Anthropic has confirmed.